Training a product-category classifier takes a retail data assistant's custom tool many minutes. The developer already replies to that call with a `tool_result` block marked `status: "running"`, so Claude Opus 4.8 can continue. His remaining puzzle is the idle moment: the side tasks are done, nothing needs saying, and the training numbers haven't arrived.

Async tools on the Claude Messages API cover this with the wait tool. Claude calls it when it has nothing further to do or say until a result arrives. The tool belongs to the application on both ends: the application declares it in `tools` and answers the call.

The waiting itself also happens in the developer's code, since the API keeps no connection open during a wait and measures no timeout. Claude may instead end its turn. In both cases the training call keeps running until its outcome comes in a later message.